**Repository setup that works locally and in Claude Code cloud sessions**

For setup that lives in the repository and runs whether a Claude Code session is local or in the cloud, define a SessionStart hook in the repository's `.claude/settings.json`. The hook won't run in an Anthropic-hosted session that has several repositories, and it won't run in a project's cloud threads. The substitute in an Anthropic-hosted environment is the environment's setup script. For a project's cloud threads in a self-hosted environment, which runs on the organization's own infrastructure, put a hook in the runner host's settings instead.